**Comparison sheet: two beta headers for adding and removing Claude's tools**

Mid-conversation tool changes let an application alter the tools that Claude can call between turns while the cached prompt prefix survives. The changes travel as `tool_addition` and `tool_removal` content blocks on a `{"role": "system", ...}` message appended to `messages[]`. Either of two beta headers turns them on, and the headers differ in what they allow.

| Question | `mid-conversation-tool-changes-2026-07-01` | `inline-tools-2026-09-15` |
|---|---|---|
| Add or remove a tool by naming it with a `tool_reference`? | Yes | Yes |
| Send a full definition in a `tool_addition`? | No | Yes, as a `tool_definition` |
| Change a tool while keeping its name? | No | Yes |
| Platform note | The only option on Bedrock Mantle and Vertex | Claude API, Claude Platform on AWS, Claude Models on Google Cloud (Anthropic managed), Microsoft Foundry |

The third row usually settles the choice. With only the `2026-07-01` header, a hidden tool can be surfaced and a visible tool can be withdrawn, but no block rewrites an existing tool's description or schema. Redefinition needs `inline-tools-2026-09-15` on one of its four platforms. Even there, the computer use and browser use tools are excluded during the beta and must be declared in `tools` and added by reference.

Check two further points in any codebase. First, earlier previews of this feature had their own beta header and their own block shapes, and both are deprecated, so swapping the header alone is not enough: the blocks must become `tool_addition` and `tool_removal`. Second, the Claude SDKs type these blocks on `client.beta.messages`, so that is where to look for them. The non-beta `client.messages.create(...)` is the call for other features, such as Agent Skills on the Messages API.

The feature covers models such as Claude Opus 5.6, Claude Sonnet 5.6 and Claude Haiku 5.5, but not Claude Sonnet 5.